The Git settings and limits of self-hosted Claude Managed Agents are what you check a repository against, because agents get only a subset of Git. SSH isn't available, and a repository is attached through its HTTPS URL. Git LFS can't be used either. On the write side, an agent can't push tags and can't delete branches, though it can push to the branches that your settings allow.